**How much detail belongs in a computer use error? Full traceback?**

Backend developer here. When an action from `computer_toolset_20260801` blows up, my instinct is to send Claude everything I logged.

**Answer:** Give a short description of what went wrong. An error for the Claude API's computer use tool is a `tool_result` with `is_error: true`, `"toolset_name": "computer"`, the call's `tool_use_id`, and that message as `content`. The same shape serves three cases: screenshot capture fails, the coordinates fall outside the display bounds, or the action fails to run. Only the wording changes, for example "Error: Failed to capture screenshot. Display may be locked or unavailable." If more computer calls followed in the same turn, don't run them; answer each with "Not executed: an earlier computer action in this turn failed."